**`too_large` refers to label data (Inference hooks)**

`too_large` is one `reason` that can accompany `sensitivity_labels.type` `unreadable` in a file frame, the request that Inference hooks sends to a Claude Enterprise organization's AI security server about an upload (file checks are in beta).

```json
{"type": "unreadable", "reason": "too_large"}
```

It means that the file's Microsoft Purview label data, or the structure that holds that data, takes more than the label read allows. The organization's file size limit plays no part in it.